**Someone who left our company had shared a personal plugin with half the team. What can the Claude Enterprise Plugins API do about it, and what happens to those shares?**

For a member-owned plugin, deletion is the only way this API can withhold it. `DELETE /v1/organizations/plugins/{plugin_id}` (scope `write:plugins`) works even after the owner has left the organization, provided the plugin's marketplace is `manual`.

The delete is permanent. It withdraws the plugin's shares, so the teammates who had access lose it, and the plugin disappears for its owner as well. The cleanup differs by ownership: deleting a member-owned plugin withdraws its shares, while deleting an organization-owned plugin removes its installation settings, which control who can use it.